`send_x_api_key`, a Ruby middleware lambda, moves the Claude API key from `authorization` back to `x-api-key` for a proxy that reads it there, in the SDK for API version `2026-10-21`:

```ruby
send_x_api_key = lambda do |req, nxt|
  next nxt.call(req) unless req.headers["authorization"] == "Bearer #{api_key}"
  nxt.call(req.with(headers: {**req.headers.except("authorization"), "x-api-key" => api_key}))
end
```

`Anthropic::Client.new` accepts it as `middleware:`. `Anthropic::AWSClient` lacks that argument, so each of its requests passes `request_options: {middleware: send_x_api_key}`.